**When an MCP group runs out of active work**

A month or more without a work-in-progress Issue or PR ends a Model Context Protocol (MCP) Working Group, and so does finishing every Issue and PR that the group meant to pursue. A decision by community moderators or core+ maintainers that the group falls short of expectations has the same effect. Interest Groups, the discussion-oriented type, are retired only through that kind of decision. These retirement conditions come from SEP-1302 (2025-08-05), a Final proposal that does not reflect changes made after finalization.